Recording who cleared conflicts on a new matter, when, and by what method takes four fields in the matter log of Anthropic's litigation-legal plugin: `status`, `method`, `cleared_by` and `cleared_date`. Three more fields, `by`, `date` and `rationale`, are nested under `override` and get values only on a bypass that the plugin's intake skill labels Path 3. In the sample row, a cleared matter, they are empty:

```yaml
    override:                   # populated only on Path 3 bypass
      by: null
      date: null
      rationale: null
```

Together these fields form the `conflicts` block of the `_log.yaml` row that the `/matter-intake` skill in the claude-for-legal repository writes.